**Remove User: what goes in the URL?**

*Removing an org member via the Claude API. How do I say which one?*

You identify the person in the path. The Claude API's beta Remove User endpoint, `DELETE /v1/organizations/users/{user_id}`, has a single path parameter, `user_id`. It is a string, and its value is the ID of the User you want taken out of the organization. With an ID such as `user_01WxYzAbCdEfGhJkMnPqRsTu`, the full URL becomes:

```
https://api.anthropic.com/v1/organizations/users/user_01WxYzAbCdEfGhJkMnPqRsTu
```

In a shell script you can keep the ID in a variable and write the path as `/v1/organizations/users/$USER_ID`.